# Runbook: A Language Smoke Test for Claude Deployments

Use this check before releasing a Claude-backed feature in a new locale. It relies on the Anthropic Python SDK.

**Step 1: Confirm the model and platform.** Multilingual support has stable status. Supported models include `claude-fable-5-2`, `claude-mythos-5-2`, `claude-opus-5-6`, `claude-sonnet-5-6` and `claude-haiku-5-5`, along with earlier ones such as `claude-haiku-4-5-20251001`, `claude-sonnet-4-6` and `claude-opus-4-5-20251101`. It is stable on the Claude API, Amazon Bedrock, Amazon Bedrock (bedrock-runtime), Claude Platform on AWS, Microsoft Foundry, and Claude Models on Google Cloud in both the Anthropic-managed and Google-managed forms.

**Step 2: Send a mismatched pair.** Ask a question in one language while the `system` parameter demands another:

```python
import anthropic

client = anthropic.Anthropic()

message = client.messages.create(
    model="claude-opus-5-6",
    max_tokens=1024,
    system="Always respond in French, regardless of the language the user writes in.",
    messages=[{"role": "user", "content": "How do I reset my password?"}],
)

print(message.content)
```

The question is in English and the request is for French, so the printed content should be French.

**Step 3: Check where the instruction lives in the real application.** Without one, Claude Opus 5.6 takes its cue from the conversation, and production code should not depend on that inference. The system prompt is the most dependable home for the target language because it remains in force across all turns.

**Step 4: Repeat for every language you serve.** Swap French for each locale in turn. Anthropic's published Global-MMLU benchmark table lists only 15 languages, English and 14 others, while Claude is capable in many more. A locale's absence from that table is a reason to test it with your own material, and it does not mean the language is unsupported.